**Q: I assumed an Anthropic course would force me to use Claude. I normally use a different chatbot, so am I locked out of Teaching AI Fluency?**

No, any chatbot will work. The examples in Teaching AI Fluency, the Claude Academy course for educators who teach and assess AI fluency, use Claude.ai, but you can do the hands-on practice in the chatbot you already use. The course recommends two things for learners. One is access to an AI chat tool for that hands-on practice. The other is active teaching or curriculum development responsibilities. Both are stated as recommendations, and the chat tool recommendation does not depend on a particular vendor.